**Q: I came across the knowledge-wiki folder in Anthropic's claude-quickstarts repo. What does it actually build?**

The knowledge-wiki quickstart lives in `managed-agents/knowledge-wiki` in the anthropics/claude-quickstarts GitHub repository and is a Claude Managed Agents quickstart. It takes a real M&A data room, the document set for a due diligence worked example, and builds it into a knowledge wiki. The wiki is plain markdown held in a versioned Managed Agents memory store. The build happens in one dynamic workflow run, inside a single Managed Agents session. Once the wiki exists, the quickstart queries it, so questions are answered from the wiki rather than by searching the raw documents from scratch each time.